Visible attorney direction of work done with Claude means that the AI output is the attorney's draft and not a substitute for advice. According to Anthropic's June 2026 guidance, which is not legal advice, this strengthens attorney-client privilege and work-product protection. The same line keeps AI use clear of unauthorized-practice concerns, which are surfacing where people use AI tools in place of a lawyer rather than under one.